**Q: Our admin asked me what we can actually see about a channel's Claude Tag configuration over the API. What does the settings part look like?**

In the example response of the Claude API's beta Get Slack Channel endpoint (`GET /v1/organizations/claude_tag/slack_channels/{id}`), `settings` has six members:

```json
"settings": {
  "enabled": true,
  "environment_id": "environment_id",
  "guest_policy": {
    "type": "allow"
  },
  "instructions": "instructions",
  "model": "model",
  "reply_mode": {
    "type": "automatic"
  }
}
```

`guest_policy` and `reply_mode` are objects with a `type` field, shown here as `allow` and `automatic`. `enabled` is `true` in the example, while `environment_id`, `instructions` and `model` appear as placeholder strings. By default these are the values that the channel stores, and a null one is inherited.